Closing down an old cloud project is the last item on a sprint board at a photo-captioning service built on Claude Platform. Among the resources marked for deletion is the key the team connected to Anthropic. A developer reasons that Anthropic could restore the stored data if the deletion turns out to be a mistake.

It could not. That key is in use for customer-managed encryption keys (CMEK), where Anthropic encrypts certain data at rest with a key held in the customer's own AWS KMS, Google Cloud KMS, or Azure Key Vault. If the key is deleted, Anthropic can't recover the data it protected, and the loss is permanent.

The key needs to come off the deletion list and stay in place. Attaching a fresh one instead isn't an option, because an attached key can't be removed or replaced.